# Porting note: moving seed events from a scheduled deployment to a session

Both scheduled deployments and sessions in Claude Managed Agents (beta) have a field called `initial_events`, but a list written for one may not work for the other. This note covers copying such a list into a session create call, where the events are handed to the new session and processed in order.

**Remove `system.message`.** A scheduled deployment accepts this type, and a session does not. The only types that session creation allows are `user.message` and `user.define_outcome`.

**Do not add events that belong to a turn.** At creation the agent has not taken a turn yet. That rules out the three response events (`user.tool_confirmation`, `user.tool_result` and `user.custom_tool_result`) and also `user.interrupt`, which would have no turn to halt.

**Count the entries.** A session takes up to 50 initial events.

**Check any outcome event.** Placing `user.define_outcome` in the list brings no special treatment. It is accepted under the same conditions that apply when it is sent to a session that already exists.

**Use the field name for your SDK language.**

| Language | Field |
| --- | --- |
| Python | `initial_events` |
| Java, PHP | `initialEvents` |
| C#, Go | `InitialEvents` |

A minimal ported call in Python, using a previously created `agent` and `environment`, creates the session and sets it working:

```python
seeded_session = client.beta.sessions.create(
    agent=agent.id,
    environment_id=environment.id,
    initial_events=[
        {
            "type": "user.message",
            "content": [
                {"type": "text", "text": "List the files in the working directory."}
            ],
        },
    ],
)
```

On Amazon Bedrock, most standard session samples need changes before they run.